**We enforce the sandbox for SSH remote sessions in Claude Desktop with the refuse setting. What still runs outside it?**

Several things do, even with `sshHostSandboxUnavailable` set to `refuse`, the key that stops SSH Code sessions on hosts where your policy's sandbox can't start. MCP servers on the host run unsandboxed, and so do hooks and `!` commands. The session's terminal is outside the sandbox as well, and that includes commands that Claude runs in that terminal. Beyond those programs, `refuse` gives no protection against the SSH user on the host, against settings stored in that user's account, or against settings in a repository.